**Why Claude Desktop asks before adding a user's plugin**

A plugin from outside the organization may run code on the user's device, so Claude Desktop on third-party (3P) stops to ask whether to continue. Three user actions trigger the question: installing the plugin, uploading it, and turning it on. Starting a session, receiving a plugin update, and using a plugin that is already on do not trigger it. From version 20.10192.0, a plugin that launches nothing on the device by itself is also exempt from this confirmation.